The `programs.efs` field on a customer's user profile (`Programs.Efs` in C# and Go) shows whether removing the Enterprise Frontier Safeguards (EFS) eligibility mark has taken effect on Claude Platform. Retrieve the user profile after the removal, and the field usually becomes `null` within seconds. Python and Rust represent that as `None`, Ruby as `nil`, and Java as `Optional.empty()`. A value that is still present after 10 minutes means some features might remain in effect, and the platform should contact its Anthropic account team.